The `computer-use-2025-11-24` beta header is required on every request in which Claude Opus 4.7, Claude Opus 4.6, Claude Sonnet 4.6, or Claude Opus 4.5 uses the computer use tool for desktop control. It pairs with the `computer_20251124` tool version, the only version those four models support. SDK users pass it through `betas` in the beta namespace. Amazon Bedrock's InvokeModel API takes the value in the request body rather than in a header:

```json
{"anthropic_beta": ["computer-use-2025-11-24"]}
```